From his desk at a commuter rail ticket vendor, a developer tries to confirm that a downloaded Helm chart is genuine before he connects Claude to the fare database. The check stops early, and outbound traffic from the office network is tightly filtered.

He is verifying a Claude Enterprise MCP tunnel release with cosign, and the error reads `tuf refresh failed`. There are two fixes, and either one is enough to try:

- Allow the connection to `tuf-repo-cdn.sigstore.dev` from the machine that runs cosign.
- Run the verification from another machine.

If the network team can't open the host today, he can verify elsewhere. Skipping the check is not a third option. A tunnel chart or image that fails verification must not be installed or run, so the chart stays uninstalled for as long as cosign fails.